**Q: On Claude Platform on AWS, I flipped the Compliance API toggle without trouble. Doesn't that mean the same IAM policy can already read the feed?**

Not necessarily, because the two steps use different IAM actions. The **Compliance API** toggle needs `UpdateComplianceSettings`. Reading the Activity Feed, where Access Transparency delivers its `anthropic_access` events about Anthropic personnel viewing your covered content, needs `ListComplianceActivities`.

If your policy allows only the first action, add `ListComplianceActivities` before you query the feed. If you're using the `AnthropicFullAccess` policy, nothing is missing, since it grants both `ListComplianceActivities` and `UpdateComplianceSettings`.